A body size of 500 MB and a request duration of 50 minutes are the two allowances that a proxy needs when it sits in front of a self-hosted Claude Managed Agents server. They exist to let big, slow file uploads pass through. The request that they apply to is `POST /v1/files`, the upload endpoint of the preview Files API.